**My Claude API research request came back paused partway through its web searches. I assumed I should drop that partial response and retry the original prompt from scratch. Is that right?**

Keep the partial response. A `stop_reason` of `"pause_turn"` tells you that the server-side loop, in which Anthropic runs server tools like `web_search`, reached its iteration limit before Claude was done. The way to continue is to send the conversation again, and that conversation must include the paused response you just received. With the paused response in the request, Claude resumes from the point where it stopped.